A subscription to screen share frames in the Zoom Meeting SDK for Windows needs one user ID. The Zoom plugin's share capture example (partner-built, in Anthropic's knowledge-work-plugins repository) picks the first entry of the sharing list through `GetItem(0)` and uses 0 to mean there is nobody to capture. Zero comes back when no share controller exists, when the list pointer is null, or when no one is sharing, so callers test for it:

```cpp
unsigned int userId = getSharingUserId();
if (userId == 0) {
    std::cout << "No sharing user to subscribe to" << std::endl;
    return;
}
```

The helper doing this lookup is `getSharingUserId()`.